**Three differences between Claude Models on Google Cloud (Anthropic managed) and the Claude API**

A request to Claude Models on Google Cloud (Anthropic managed) departs from a Claude API request in its base URL, its authentication and its handling of the workspace.

* **Base URL:** a project-scoped URL on `claude.googleapis.com` takes the place of `https://api.anthropic.com`.
* **Authentication:** the request carries an `Authorization: Bearer` header with a Google access token and omits `x-api-key`.
* **Workspace:** the workspace ID is part of the URL, so no `anthropic-workspace-id` header is sent.

The same three changes convert a Claude API cURL sample.